Back from leave, a deputy general counsel finds two dates have passed: one for a policy fix, and one for commenting on a proposed rule, with nothing filed. He needs to know how each gets handled.

The gap-surfacer skill in the regulatory-legal plugin of Anthropic's claude-for-legal repository treats them slightly differently. For a compliance gap past its due date, Claude is told to flag it overdue in the report and preview a Slack DM that waits for his confirmation. One exception: a gap on an unverified rule (`status_verified: false`) is never classed Overdue and is marked "Review needed" instead.

For a `comment-decision` item whose deadline passed with no comment filed, Claude flags it overdue, previews a DM and waits for confirmation. It also asks the owner to update the item, with a note, to `risk-accepted` (a deliberate choice not to comment) or `closed` (a comment was filed).